Three times this quarter, a program manager at a hotel group has moved the launch date for a booking-support agent, each time because a different department raised something new. She wants to know whether this pattern is unusual. Anthropic's forward deployed engineering (FDE) team, writing in December 2026, describes it as a tendency in enterprise agent projects. Stakeholder groups often have different expectations of what the agent needs to do and what evidence they need before it goes live, so issues surface late and the working team faces repeated setbacks. The examples in "How Anthropic's engineers turn ideas into AI agents" are gaps in data access, a moving acceptance bar, and a first security review the week before go-live. The team's answer is a repeatable playbook, which lets a working team anticipate those steps and keep momentum toward production.